**When to register scripts and handlers for Zoom Virtual Agent on iOS**

Before any web interaction takes place, an iOS app that hosts Zoom Virtual Agent in a `WKWebView` must already have its scripts and message handlers registered. Setting them up after interaction has begun breaks the required order. This ordering is a hard guardrail of `virtual-agent/ios`, the skill that the partner-built Zoom plugin for Claude provides for this integration in Anthropic's knowledge-work-plugins GitHub repository.